# Annotated terminal session: handing a Developer API key to the Claude SDK and CLI

Tomás has just created a Developer API key, the secret that lets code call Claude, for a reporting tool that works with two workspaces. The notes follow his afternoon.

**14:02, browser.** The Claude Console displays the full key. This is the only time it will do so, so Tomás copies the value into his team's secrets manager before closing the dialog. Had he lost it, the remedy would have been to create a new key.

**14:05, first bash window.**

```bash
export ANTHROPIC_API_KEY="sk-ant-..."
```

Tomás puts his real key between the quotes. His tool needs no code to load it, because the SDK and the CLI both read `ANTHROPIC_API_KEY` automatically.

**14:20, editor.** When creating the key, Tomás set **Scope**, the setting for the workspace a key works in, to **Organization**, the choice for a key that needs several workspaces. That choice has a condition: each Claude API request made with the key must name a workspace in the `anthropic-workspace-id` header. He goes through the tool's requests and confirms that every one carries it.

**15:10, second bash window.** The variable isn't set here. The `export` command applied to the shell session in which he ran it and to no later window. Tomás fetches the key from the secrets manager and runs the command again. Making the variable available in every new shell is a separate setup, as is setting it on Windows, and he adds the first of those to his task list.